**Q: How many components should I account for when mapping outbound connections in a self-hosted Claude Managed Agents deployment? I've counted one, the server.**

Count three.

The server is the first. It connects only to a defined set of destinations, such as its inference provider, its database, and the MCP servers and Git hosts that you allow.

The egress gateway is the second, if you run it. It connects to the hosts that you list for it and sends those hosts the credential values that you store for them.

Workers are the third. These programs run the agent's shell and file tools, and the server's destination list doesn't cover them. A worker can reach whatever you allow its container, VM, or other sandbox to reach, and so can every command that an agent runs through it.